**I added `workspace:manage_tunnels` to our federation rule and the Tunnels API still sends the setup Job a 403. Did I miss something? (MCP tunnels, Claude Platform.)**

Probably the workspace membership. A `403` that follows a successful token exchange has two possible causes: the federation rule's scope lacks `workspace:manage_tunnels`, or the rule's service account isn't a member of the workspace the tunnel belongs to. You've handled the first, so add the service account to the tunnel's workspace. Both the scope and the membership need to be in place for the setup component, which is the Helm Job or the Compose `setup` service. MCP tunnels on Claude Platform are in research preview.